# Cowork tasks that stayed on your computer

A Cowork task that stayed on your computer is an earlier task that ran locally rather than in the cloud. Claude leaves it on that computer so you can finish it, and a banner on the task says it runs only there, which means you keep working on it in Claude Desktop. Enterprise plans add one exception: if an admin turns off Cowork for your role or for your organization, these tasks open read-only.